Before a sales demo, Felipe wants to know whether his company's CRM page will appear inside Claude. He also hopes that one successful trial will let him promise prospects the same experience.

His MCP App shows the page as an embedded site, a website loaded in an `<iframe>` inside the app's view. For custom connectors, which users add to Claude by URL, embedded sites are available to a limited set of organizations, and not in every conversation. Felipe can check his own organization by testing with a custom connector. Where the feature is available, Claude lists the declared origins and asks him to allow them.

The result covers his organization only. He can't tell from it what people in other organizations see, so the view should keep a fallback for conversations where it opens without the site.